A solo general counsel has no connected folder of the target's agreements and no list from the seller. He did upload the purchase agreement when he first set up the deal tracker, and he wants some starting inventory of contracts to work from.

The integration-management skill in Anthropic's claude-for-legal corporate-legal plugin has a fallback for this case in its `--contracts` mode. When neither a connected repository nor an uploaded list is available, it tells Claude to read the Material Contracts schedule from the disclosure schedules of the purchase agreement that was uploaded during `--init`.

That schedule yields the minimum required list: the parties and the contract types. It does not settle how each contract can be assigned, so the assignment clauses will still need manual review.